Shoppers reach an aquarium store's in-shop advisor every 20 to 40 minutes, and each chat is a rapid exchange that ends within a few minutes. All chats share one large fish-compatibility guide. The developer wonders whether the guide can outlast the gaps while each short conversation stays on the cheaper lifetime.

The Claude API allows this. An explicit `cache_control` marker with a 1-hour TTL (cache lifetime) goes on the system prefix, and automatic prompt caching, the top-level field, keeps its 5-minute default for the conversation tail:

```json
{
  "cache_control": {"type": "ephemeral"},
  "system": [
    {"type": "text", "text": "<compatibility guide>", "cache_control": {"type": "ephemeral", "ttl": "1h"}}
  ],
  "messages": [...]
}
```

The combination is valid because the longer TTL comes first in the prompt. The opposite order, a 5-minute marker followed by a 1-hour automatic entry, breaks the ordering rule. The top-level field works only where automatic caching is available.